# Choosing a Message Shape in the Zoom Plugin's Chatbot Example

The chatbot example in the Zoom plugin for Claude (anthropics/knowledge-work-plugins) builds every Zoom chatbot message as a `content` object. That object may carry a `head`, whose `text` is the title, and it carries a `body`, an array in which each element declares its `type`. The choice among the example's helpers depends on what the message must do.

| Need | Helper | Element type | Title in `head` |
|---|---|---|---|
| Say something | `sendTextMessage` | `message` | No |
| Offer buttons | `sendMessageWithButtons` | `message` plus `actions` | Yes |
| Show key-value data | `sendMessageWithFields` | `fields` | Yes |

**Choose plain text** when words are enough. The whole content is `body: [{ type: 'message', text: ... }]`.

**Choose buttons** when the user should pick an option. An `actions` element follows the message text, and each of its `items` has `text`, `value` and `style`. A button supplied without a style receives `'Default'`.

```javascript
{
  type: 'actions',
  items: buttons.map(btn => ({
    text: btn.text,
    value: btn.value,
    style: btn.style || 'Default'
  }))
}
```

**Choose fields** when the information consists of labelled values. The `fields` element lists `items`, each made of a `key` and a `value`, beneath the title.

```javascript
{
  type: 'fields',
  items: fields.map(field => ({
    key: field.key,
    value: field.value
  }))
}
```

All three helpers pass their finished content to the same function, `sendChatbotMessage`.